**Q: I'd rather not have just anybody signing off on work for the agent. In Anthropic's Long-Horizon Coding Agent demo, where do I say who can approve an issue?**

A: That list goes in the GitHub repository variable `AUTHORIZED_APPROVERS`. It holds comma-separated GitHub usernames for rocket-reaction approval, meaning approval given by adding a 🚀 reaction to an issue. The demo builds full-stack applications from GitHub issues, and the first-run steps in its LEARNINGS.md deployment checklist call for the 🚀 reaction to come from an `AUTHORIZED_APPROVERS` account. You set the variable during GitHub repository setup, along with others such as `AWS_REGION`. The repository, anthropics/riv2025-long-horizon-coding-agent-demo, is archived and no longer maintained.